**Four misconceptions about running Claude's text editor tool**

The text editor tool (`str_replace_based_edit_tool`; type `text_editor_20250728` for Claude 4 and later models) lets Claude view, create and edit files, while the developer's application performs the actual file operations. These beliefs cause trouble in new implementations.

**"A near match is good enough for `str_replace`."** The `str_replace` command swaps old text for new text, and the old text has to match the file exactly. Confirming that it occurs exactly once is the application's responsibility. With any other count, the application returns an error message.

**"If the write fails, the original file survives."** An error while writing back the edited text would leave the file empty. A Python handler guards against an encoding failure at that point like so:

```python
with open(file_path, "w", encoding="utf-8", errors="replace") as f:
    f.write(new_content)
```

With `errors="replace"`, invalid Unicode is written as `?` and the write goes ahead.

**"A backup folder inside the project is fine."** The application should copy files with its own backup system before edits are allowed, above all for important or production code. The directory holding those copies should be kept outside the directories that Claude can edit, so a folder within an editable project is the wrong place.

**"A nickname for the file is enough."** When work spans multiple files or directories, prompts should give the path clearly. "Review my helper file" is the less helpful form; "Can you check my utils/helpers.py file for any performance issues?" is the better one.